**Q: I assumed that under the competitive-analysis skill, the slide titles I dictate are just a starting point and Claude polishes them into something punchier. True?**

A: Not true. The prompt-fidelity standard in the `competitive-analysis` skill, from Anthropic's anthropics/financial-services repository, treats anything the user specifies as a requirement rather than a suggestion. A title such as "Overview and Competitive Scope" keeps that wording and is not replaced with "FY2024 Competitive Landscape." The same standard covers other specifics. An "embedded chart" means a real chart object with data labels, not a formatted table. Seven listed competitors means all 7 appear, and a 2015-2025 range includes every year. Stated ratios also stay exact, so "surpasses DoorDash 4:1, Lyft 8:1" does not become "7.6x Lyft."